**Is Claude for Small Business a separate model?**

No. Claude for Small Business is a plugin for Claude Cowork. Anthropic built it alongside QuickBooks, PayPal, HubSpot, Canva, DocuSign and other popular small business tools. The plugin connects Claude to the tools that owners already use and does back-office work, the kind that Lina Ochman, Anthropic's Head of U.S. SMB, describes as eating up owners' evenings. On timing, Ochman's article "What 1,000 small business owners taught us about AI," dated September 10, 2026, says Anthropic launched Claude for Small Business in May.